**Q: Some of the data my agent looks for won't always exist. How do I mark a field as "only if you find it" in a Claude Agent SDK output schema?**

Define the field under `properties` and keep its name out of the `required` array. The agent supplies the values it can find and omits the others. This works the same way in TypeScript and Python.

Take an agent that reports TODO comments with git blame details. Blame information may not exist for every file, so `author` and `date` are declared but optional (TypeScript shown):

```typescript
const todoItem = {
  type: "object",
  properties: {
    text: { type: "string" },
    file: { type: "string" },
    line: { type: "number" },
    author: { type: "string" },
    date: { type: "string" }
  },
  required: ["text", "file", "line"]
};
```

A TODO with no blame data comes back with `text`, `file` and `line` only.